# Sizing a large tool catalog: the `available_tools_limit_exceeded` ceilings

Applications that feed thousands of tools into one Claude Messages API conversation need to plan around four limits. They apply to the beta enabled by the `inline-tools-2026-09-15` header, in which a `tool_addition` block inside a `role: "system"` message can supply a tool's whole definition (by value). The beta runs on models that support mid-conversation system messages, for example `claude-sonnet-5-6`.

| What is measured | Ceiling |
| --- | --- |
| Deferred tools (`defer_loading: true`) available after any message | 10,000 |
| Tools defined after the first user message and available after any message | 10,000 |
| Total size of definitions sent after the first user message that remain available after any message | 4 MB (4,194,304 bytes) |
| Rendered tool text | 4 MB (4,194,304 bytes) |

Exceeding a single row is enough to fail the request. The response is a 400 error whose `error.details.error_code` is `available_tools_limit_exceeded`. The first three rows are evaluated after any message, so a peak in the middle of the history matters as much as the final state.

**Where a tool should start.** A tool already known at the first request belongs in the `tools` array. If the model shouldn't see it yet, declare it with `defer_loading: true` and offer it later through a `tool_addition` reference. Reserve `tool_definition` for tools that appear or change after the first request.

**Withdrawing tools.** The first three ceilings count what is available. A `tool_removal` block withdraws a tool from its position onward, and it takes a reference such as `{"type": "tool_reference", "name": "..."}` even under this header. The withdrawn tool can be re-offered or defined afresh later on.